**Q: Got a `left_click` from Claude's computer use toolset with `"text": "shift"`. Should I click and then type the word "shift"?**

No. On the click members of `computer_toolset_20260801`, and on `left_click_drag` and `scroll`, the optional `text` names modifier keys. The values are `shift`, `ctrl`, `alt` and `super` (the Command or Windows key), or a combination joined with `+`, such as `ctrl+shift`. Hold them for that one click or scroll, then let go. The separate `hold_key` member works differently, keeping a key down for a set duration.

This block is a shift+click, which can extend a selection:

```json
{
  "type": "tool_use",
  "id": "toolu_01Qg8m3XqC5aRy7tD2eS4jUg",
  "name": "left_click",
  "toolset_name": "computer",
  "input": { "coordinate": [500, 300], "text": "shift" }
}
```